A browser action can be implemented, compile cleanly and still be switched off if it was written as an arrow-function class field. The Anthropic TypeScript SDK detects only members that a subclass of the beta `BetaAbstractBrowserToolset20260801` defines as methods. An undetected member is handled like one the backend does not support and the driver never overrode: it reaches the API marked `enabled: false`. The method form avoids this.

```ts
// detected: written as a method
protected override async left_click(ctx: BetaToolsetCallContext, input: Beta.BetaBrowserLeftClickInput) {
  await this.backend.click(input.target, input.tab_id);
}
```